Code that relies on an `ant` CLI sign-in has to be able to find that sign-in. On Windows, this means that after running `ant auth login` in Windows Subsystem for Linux (WSL), you run your Claude API code in WSL as well. The CLI gets into WSL through the same curl command used on macOS and Linux:

```bash
curl -fsSL https://platform.claude.com/install/ant.sh | sh
```